**How consumption works on Claude Enterprise**

Claude Enterprise gives an organization Claude in chat, Claude Code, Claude Cowork and Claude Design, and inside tools that teams already use, including Microsoft 365, Chrome and Slack. Pricing is per seat and usage-based. All users draw on one shared consumption pool, so admins need to know where tokens go.

Surfaces differ in token intensity. Core chat (conversation, summarization, drafting, Q&A) is the lighter one, and its usage scales with message length and conversation history. Claude Code is heavier because every coding session carries system prompts, file context, tool calls and multi-turn reasoning. Claude Cowork is also heavier: agentic workflows, multi-step task execution and Skills produce significant intermediate tokens that the end user may never see. One Cowork task or one Claude Code debugging session can use many more tokens than a chat, and users often don't realize it, so onboarding messages should tell them.

Admins have five levers:

1. Setting spend caps.
2. Configuring role-based access controls (RBAC), which manage users as groups.
3. Educating users.
4. Choosing the right model and effort level for each task.
5. Measuring what the spend produces.

Spend limits are the primary tool among these. They exist at three levels: the organization, the group (with RBAC) and the individual user. An optional pooled budget gives a group one shared monthly amount. The recommended starting point is group-level limits together with per-user limits, with the group cap overridden at the user level for outliers. A non-technical product manager who needs Claude Code for a specific project is a typical outlier.